**Forced tool use and async tools**

Forced tool use is the Messages API feature that makes Claude call a tool rather than reply directly; it can require some tool call or a call to one particular tool. Async tools, also in the Messages API, address slow tools. Your application answers the tool call immediately, Claude carries on working, and the tool's result is sent once it is ready.